**How often does Claude Desktop look for config updates from Claude for Government?**

About every 10 minutes, and also each time the app launches. The exception is older builds: on Claude Desktop versions earlier than 1.46388.1, the periodic check runs about every 30 minutes instead. Both intervals are approximate. This check is how a change that an administrator makes on the tenant or organization configuration pages of the Claude for Government portal gets to a connected device, so the administrator has nothing to push through a device management system.